**Do I add the compaction settings only once the conversation gets big, and do I need to pick a threshold?**

Neither. Send the settings on every turn and let compaction, the Claude API's beta server-side summarizing of earlier context, fire on its own at the default trigger of 150K input tokens. In the Anthropic Python SDK, each turn goes through the beta namespace with the accumulated `messages` list:

```python
response = client.beta.messages.create(
    betas=["compact-2026-01-12"],
    model="claude-opus-5-6",
    max_tokens=16000,
    messages=messages,
    context_management={"edits": [{"type": "compact_20260112"}]},
)
messages.append({"role": "assistant", "content": response.content})
```

No trigger value appears in the call because none is required. The last line keeps the returned `compaction` block in the history, which later requests need. Supported models are Fable / Mythos 5/5.1/5.2, Opus 4.6+ and Sonnet 4.6+.